The address api.pagespool.com is what the component "Pagespool for gnuplot" connects to. That component is one of two parts bundled in a Claude marketplace plugin that graphs formulas, and the second part carries the name graphing-calculator. Together these two make up the included contents shown on the listing for the Graphing Calculator plugin for Claude.